**Q: Are changes to the compliance API's own settings logged anywhere?**

Yes. The Claude API's compliance activities feed, `GET /v1/compliance/activities`, has an activity of type `org_compliance_api_settings_updated` (object `OrgComplianceAPISettingsUpdated`) for updates to the organization's compliance API settings. Two fields describe the outcome. `compliance_api_enabled` says whether the compliance API is enabled for the organization, and `compliance_api_logging_enabled` says whether compliance activity logging is enabled. Both describe the state after the change, not before it. Each one is an optional boolean that may also be null, so handle a missing or null value in addition to `true` and `false`.